Four files matter to Hana's new proxy service: a key issued on claude.ai, a combined authority file, and a certificate with its private key. She is a DevOps contractor, and she wants to know how the service finds each one.

The systemd unit for Claude Code's self-hosted Agent Proxy (public beta) names them with environment variables in `/etc/systemd/system/agent-proxy.service`:

```ini
Environment=SELF_HOSTED_AGENT_PROXY_KEY_FILE=/etc/agent-proxy/agent-proxy-key
Environment=SELF_HOSTED_AGENT_PROXY_CA_FILE=/etc/agent-proxy/interception-ca.pem
Environment=SELF_HOSTED_AGENT_PROXY_TLS_CERT_FILE=/etc/agent-proxy/tls.crt
Environment=SELF_HOSTED_AGENT_PROXY_TLS_KEY_FILE=/etc/agent-proxy/tls.key
```

The first points to the file that holds the Agent Proxy key. The second points to the interception certificate authority's key and certificate in one `.pem` file, not to `interception-ca.crt`. The last two point to the listener certificate and its private key. If Hana keeps these files somewhere else on the VM, she changes the paths in the unit to match.